**My old `coordinator` agent never ran workflows, so its prompt says nothing about them. Can the prompt stay untouched when I upgrade the type?**

Usually it needs one more line. A Claude Managed Agents (beta) agent moving to `multiagent_20261001` normally gets `workflows: {"type": "enabled"}`, which lets it start workflow runs: background executions of a program it writes to run many agents in phases. The same `agents.update()` call should carry a `system` prompt that says when to start one, for example: "For a change across many files, start a workflow run that reviews them in parallel." Give sessions a budget too, since a run's agents use tokens.

If workflows are unwanted, cost must stay low, or the agent's only entry was an advisor, send `workflows: {"type": "disabled"}` and skip the line. Amazon Bedrock agents stay on `coordinator`.